`/commercial-legal:review`, a skill in Anthropic's Commercial Counsel plugin, produces a full review memo in the format of the review skill it selected. The routing decision is logged at the top. The memo goes deviation by deviation, supplies specific redline language and names an approver. It is saved wherever House style, in `~/.claude/plugins/config/claude-for-legal/commercial-legal/CLAUDE.md`, says work product goes.